Jonas splits big changes into a chain of small branches, each built on the previous one, and manages the chain with Graphite. Working on the third branch, he wants feedback on that layer alone. His habit has been to look up the parent branch's name and type out a comparison by hand.

Claude Code can work out the base for him. When he runs `/code-review` with no target on a branch stacked with Graphite or git-town, Claude Code v2.1.347 or later compares against the parent branch when it detects the stack. This replaces the usual baseline, which is the default branch of the `origin` remote.

Both the version and the detection are required. When Jonas wants the whole branch reviewed, he passes a target:

```text
/code-review main...my-feature
```